**I thought `best_effort` mode for fallback credit never returns an error. Why did my continued retry get a 400?**

`best_effort` can still fail when the retry is a continued response, meaning that it sends back the refused partial output for another Claude model to pick up. In the fallback credit beta, two cases apply. If the token fails on a continued response, `strict` mode returns a 400 error, and `best_effort` mode also returns a 400 error on models that reject prefill. If the request is one that can't be continued at all, a continued response is a 400 error in both modes. Because that second case is always an error, the outcome reason `continuation_excluded` is never returned, and your code needs no handler for it.